**I've never touched MCP tunnels and don't have a server of my own handy yet. What's the fastest way to see one work?**

Run the quickstart. It is the shortest path to a working tunnel, and it uses Docker Compose with a sample MCP server. MCP tunnels on Claude Platform are in research preview and connect a workspace to private Model Context Protocol servers, which Claude Managed Agents and the Messages API can then reach.

If you're new to the feature, get a tunnel working locally with the quickstart before you configure a production deployment. After that, choose between the Anthropic Helm chart for a Kubernetes cluster and Docker Compose on a VM.